A product designer is testing a project board where cards move between columns by being grabbed and pulled. He wants Claude to move a card and needs to know how the starting and ending spots are described.

The Claude Messages API's `computer` toolset has a `left_click_drag` action for this. It arrives as a `ComputerLeftClickDragToolUseBlock` with a `ComputerLeftClickDragInput`, and it clicks and drags the cursor from `start_coordinate` to `coordinate`. Each is an array of exactly two numbers, (x, y), where x is pixels from the left edge and y is pixels from the top edge.

```json
{ "start_coordinate": [150, 300], "coordinate": [600, 300] }
```

This drag begins 150 pixels from the left edge and ends 600 pixels from it, staying 300 pixels below the top. The field named simply `coordinate` is the destination.